An assistant corporate secretary is planning next month's workload and needs to know which annual reports and franchise taxes fall due soon, and whether anything has already slipped. The report mode of the entity-compliance skill, part of the corporate-legal plugin in anthropics/claude-for-legal, answers this from the company's compliance tracker, a YAML file of entities and their filings. It surfaces upcoming filing deadlines and flags overdue items:

```
/corporate-legal:entity-compliance --report [--days 30|60|90|180]
```

Without `--days`, the window is the next 90 days. Since he only cares about the coming month, he runs:

```
/corporate-legal:entity-compliance --report --days 30
```

The other listed windows are 60, 90 and 180 days. State due dates can change, so the skill warns that deadlines should be confirmed with the registered agent or the relevant Secretary of State before he relies on them.